# Troubleshooting: an elicitation answer came back in `data`, but was it applied?

**Applies to:** Claude Managed Agents on Amazon Bedrock, beta Send Events endpoint (POST `/anthropic/v1/sessions/{session_id}/events`).

**Symptom.** An application answers an `agent.mcp_elicitation` event by sending a `user.mcp_elicitation_response` event with the response `{"type": "accept"}`. The call returns 200 and `data` contains a `BetaManagedAgentsBedrockUserMCPElicitationResponseEvent`, yet the answer seems to have had no effect.

**Cause.** The echo is not proof. The Send Events response contains this event for each answer sent, including answers that the service did not apply. Only the first answer is applied; on a session that accepts events, a repeated answer or one sent after the call has ended still gets a 200.

**Check.** Look in the session's event list, not a child thread's, for an event with the same `mcp_elicitation_id`. That list holds only the applied answer. If no such event exists, the elicitation is still waiting only when its id appears in `stop_reason.event_ids` of the latest status event of a thread that is not `terminated`.

**Also check for an interrupt.** A `BetaManagedAgentsBedrockUserInterruptEvent` in `data` means an interrupt was sent, which pauses the agent and gives the user control again. Events apply in order, so `accept` followed by a `user.interrupt` that reaches the thread results in no tool call.

**Related error.** In general `data` can hold six types: the two named above plus `BetaManagedAgentsBedrockUserMessageEvent`, `BetaManagedAgentsBedrockUserToolConfirmationEvent`, `BetaManagedAgentsBedrockUserCustomToolResultEvent` and `BetaManagedAgentsBedrockSystemMessageEvent`. A request holding an elicitation answer, however, may add only other elicitation answers and interrupts; any other type causes a 400 error.